An auction house drafts lot descriptions with Claude through Amazon Bedrock's InvokeModel API. A developer copied a header from a Claude API example to switch on two experimental features, checked the spelling twice, and still sees no sign of them.

InvokeModel doesn't read beta names, the identifiers of experimental Claude features, from a header. It reads them from the request body, in an array called `anthropic_beta`, spelled with an underscore. Each name is its own element:

```json
"anthropic_beta": ["feature1", "feature2"]
```

On Amazon Bedrock the placement depends on which API is called. Claude in Amazon Bedrock on `bedrock-mantle` endpoints takes the names in the `anthropic-beta` header, so the copied header would have been the right form there. The names are the same in both places when accepted, but not every platform accepts every beta.